A tooling engineer logs each moment a member of his Claude Code agent team finishes a turn, and he wants an identifier for the teammate in each record, beyond its name. His script finds one on some runs and crashes on others when the value is missing.

The value he is reading is `agent_id`, one of the common input fields that hooks receive. On the `TeammateIdle` event, which runs when an agent team teammate is about to go idle after finishing its turn, `agent_id` identifies the in-process teammate that is about to go idle.

Two conditions apply. It requires Claude Code v2.1.290 or later on this event, and it may be absent. His script should treat `agent_id` as optional and can fall back on `teammate_name`, the `TeammateIdle` field holding the teammate's name.